**Does desk_agent generate fresh tasks each time I load it? I'm assuming my runs won't be comparable.**

That assumption is mistaken: loading the tasks of desk_agent, the eval behind the Claude Cookbooks latency cookbook, never generates anything. The set is fixed at 154 tasks stored in `data/final/`, made up of 50 letters, 54 quotes and 50 pre-screens. They were generated a single time from a fixed seed, and that seed is recorded in `meta.json`. The answer keys come from a solver that applies the rules of the policy manual the assistant follows, which means each key can be derived from the manual together with the task's own material.